The unused certificate procedure, Revoke an unused certificate, handles a certificate authority (CA) that appears on a Claude Enterprise MCP tunnel's page and that nobody can account for. You follow it with an Owner. It opens by excluding a harmless explanation: an old CA that one of the installs still serves. When that check leaves the CA unexplained, respond to a compromised MCP tunnel as well. The Owner having revoked the CA doesn't remove that requirement.